A doctoral student in chemistry opens Claude, looks for the analyses she saved over a semester in her old desktop research app, and sees none of them. She fears that everything was erased when the app shut down and starts planning to redo the work from her paper notes.

Redoing it is unnecessary. Work saved in the Claude Science desktop app won't be deleted now that the app has closed. It also won't move to Claude automatically, so waiting for it to appear won't help. She has to add it to Claude herself, at claude.ai/move-claude-science.

The standalone app's access ended on December 16, 2026 for Pro, Max, Ultra and Team plans and on January 8, 2027 for Enterprise plans. Claude Science is now in Claude.